**Someone told me the newest Opus got so cheap it undercuts Sonnet. True for Claude Opus 5.6?**

That's a mix-up. Claude Opus 5.6 is cheaper per token than older Opus models, from Claude Opus 5 back to Claude Opus 4.1, and it matches the price of Claude Opus 5.5. The Sonnet comparison goes the other way. Claude Opus 5.6 charges more for input and more for output than Claude Sonnet 5, Claude Sonnet 5.5 and Claude Sonnet 5.6. So if your code sends `claude-sonnet-5`, `claude-sonnet-5-5` or `claude-sonnet-5-6` today, plan for higher prices on both sides of each request after you switch to `claude-opus-5-6`.